**Telling whether a session's agent works with other agents**

A Claude Managed Agents session object (beta) shows its orchestration setup in one of three ways. A single-threaded agent yields null. A roster of agents to spawn as session threads, possibly with `advisor` entries for a model that the primary thread may consult mid-turn, comes with `type: "coordinator"`. Three settings come with `type: "multiagent_20261001"`: `advisor` (consulting an advisor model), `subagents` (spawning session threads) and `workflows` (starting workflow runs). The field to inspect in the `POST /v1/sessions` response is `agent.multiagent`.